The Beautiful.ai plugin, a presentation tool in the Claude marketplace on claude.com, does not stop after producing a first deck. Its listing says the user can keep going on the deck it just built or on any deck they already have. The edits it names are rewriting slides, adding slides, redesigning slides, adding images and restructuring the deck.